# Design note: preconditions for unprompted removals in a WSL sandbox

**Goal.** Let Claude Code (v2.1.311 or later) run `rm` and `rmdir` on critical paths, such as its working directory, with no prompt in `bypassPermissions` mode by launching with `CLAUDE_CODE_EVEN_MORE_DANGEROUSLY_SKIP_PERMISSIONS=1`. This is acceptable only because the sandbox is isolated and we can afford to lose its contents. A command like `rm -rf ~` could run without asking.

**Precondition 1: our own settings and hooks.** With `permissions.blockReadsOutsideWorkingDirectories` on, the prompt remains. Every settings file that sets it to `true` must lose the setting, followed by a restart of `claude`. Likewise, a `PreToolUse` hook that answers `ask` for a removal keeps the prompt, so its return value has to change.

**Precondition 2: managed settings.** Until Claude Code has successfully read the managed settings sources, the variable is inactive. Server-managed settings that keep failing to load and failed registry queries are separate cases. Any other read failure goes to whoever manages that source.

**Precondition 3: the Windows registry.** WSL and Windows sessions need the registry to answer, even if WSL doesn't use it for settings. The query can fail for the whole session in three setups:

- WSL with interop off, which we fix by turning interop on
- WSL on a Windows installation that isn't in English
- A container on a WSL2 kernel

For the last two, a person runs the removals by hand.

**Acceptance check.** The startup line should read `is set, so dangerous rm commands can run without a prompt`, meaning removals can skip the prompt once managed settings and plugin hooks have loaded.